**The Hugging Face listing in the Claude marketplace**

Hugging Face has an entry in the Claude marketplace at claude.com/marketplace/plugins/hugging-face. Its tagline reads "Access the Hugging Face Hub and thousands of Gradio Apps", and its description says that it "Provides access to Hugging Face Hub information and Gradio AI Applications." The listing therefore covers two things: information from the Hub, and a large set of AI applications that it calls Gradio apps. A user adds it with the "Add to Claude" button on the page, which opens in a new tab.

Ten tools appear under the listing's Tools heading, in this order:

1. `hf_whoami`
2. `space_search`
3. `model_search`
4. `model_details`
5. `paper_search`
6. `dataset_search`
7. `dataset_details`
8. `hf_doc_search`
9. `gr1_flux1_schnell_infer`
10. `gr2_0_abidlabs_easyghiblis_ndition_generate_image`

Sorting these by name shows a pattern. Half of the ten are search tools, each ending in `_search`: `space_search`, `model_search`, `paper_search`, `dataset_search` and `hf_doc_search`. Two more are details tools, each ending in `_details`: `model_details` and `dataset_details`. Models and datasets are the only subjects that have both kinds, so `model_search` is paired with `model_details` and `dataset_search` with `dataset_details`. The space, paper and doc searches have no matching details tool on the list.

Three tools fall outside both groups. One is `hf_whoami`, which opens the list. The other two close it and have names that begin with `gr1_` and `gr2_`: `gr1_flux1_schnell_infer` and `gr2_0_abidlabs_easyghiblis_ndition_generate_image`.